The 200k input token mark was a pricing threshold on Claude Platform on February 5, 2026: requests above it fell under long context pricing. Very large inputs were possible then on Claude Sonnet 4, Claude Sonnet 4.5, and the newly supported Claude Opus 4.6. The feature that those three models shared, in beta on that date, was the 1M token context window.